# How to read a Claude Tag Bundle's repositories in Python

A Claude Tag Bundle grants Claude access to GitHub repositories where it is attached in Slack. These steps show how to see what a Bundle lists, using the Python SDK.

**1. Confirm eligibility.** The Claude Tag API is a beta (header `experimental-claude-tag-2026-10-21`) that is open to Claude Enterprise organizations only.

**2. Set up the key.** In addition to the general Claude Tag API prerequisites, you need an Enterprise Admin API key in `ANTHROPIC_API_KEY`. Reading the lists takes the `read:claude_tag` scope. Changing them takes `write:claude_tag`.

**3. Find the Bundle ID.** It starts with `capp_`.

**4. Call `retrieve`.** A single request returns both of the Bundle's lists:

```python
client = anthropic.Anthropic()

result = client.beta.organization.claude_tag.bundles.repositories.retrieve(
    "capp_011CZkZjLP1cWxj5EtMmdgbq"
)

for repository in result.repositories:
    print(repository)
```

**5. Interpret the response.**

```json
{
  "type": "bundle_repositories",
  "bundle_id": "capp_011CZkZjLP1cWxj5EtMmdgbq",
  "repositories": ["acme-labs/*", "acme/api"],
  "read_only_repositories": ["acme/docs"]
}
```

The `repositories` field is the write access list, and those repositories are readable too. The `read_only_repositories` field holds the ones this Bundle lets Claude read but not write to. Here Claude can write to `acme/api` and only read `acme/docs` through this Bundle. The loop above prints just the write list. To print the other one, iterate over `result.read_only_repositories` from the same result, with no second request.